Copying passages out of annual reports and pasting them into prompts is how Oluwaseun, an equity research assistant, has been comparing companies. He would like each PDF to be searchable on its own.

A LlamaIndex query engine does this through retrieval-augmented generation (RAG). The Claude Cookbook's ReAct agent tutorial from March 2024 builds one in Python in three steps: load, index, and convert.

```python
from llama_index.core import SimpleDirectoryReader, VectorStoreIndex

lyft_docs = SimpleDirectoryReader(input_files=["./data/10k/lyft_2021.pdf"]).load_data()
lyft_index = VectorStoreIndex.from_documents(lyft_docs)
lyft_engine = lyft_index.as_query_engine(similarity_top_k=3)
```

Beforehand, the tutorial sets Claude Opus 5.5 and a Hugging Face embedding model on `Settings`. It repeats the three steps for `uber_2021.pdf`, so the Uber and Lyft 2021 10-K SEC filings each get a separate index and engine, ready for a Claude-backed agent.